**Should I bother resizing photos myself before sending them to Claude Opus 5.6? It just needs to tell cats from dogs.**

For a job like that, yes. Claude Opus 5.6 is on the high-resolution tier (Claude 4.7 and later models), where an image can use up to roughly three times more visual tokens than it would on a standard-tier model. A 3840x2160 px image, for instance, costs 4,784 tokens against 1,560. The added fidelity serves computer use, screenshot understanding and dense documents. When you don't need it, downsample before sending to control token costs. Resizing ahead of upload has two further benefits: it minimizes latency, and it simplifies workflows that rely on pixel coordinates.